An orchestra's operations developer, who is an Owner of its Claude Enterprise organization, has an Azure key prepared and needs to know where to enter it.

For Claude Enterprise, customer-managed encryption keys (CMEK) are configured in claude.ai. Open **Data and privacy** under **Organization settings** and find **Encryption keys**:

```text
https://claude.ai/admin-settings/data-privacy-controls
```

Click **Add key**, type a **Display name**, and select **Azure Key Vault**. Tick the checkbox confirming you have read the CMEK documentation, then click **Continue**. Compare the key with the **Organization tag** displayed, fill in **Vault URI**, **Key name** and **Tenant ID**, leave **Client ID** empty, and click **Add**.

This can't be undone. The organization takes one key, which can't be removed or replaced, and it turns off or changes some features for every user. If the key is deleted, Anthropic can't recover the data it protects.